The build image for a veterinary appointment app was pinned months ago, and Hana is about to add two things to the repository: a vault file and a lead agent that names its helper by file path. She wants to know whether the pinned command-line tool is new enough.

On Claude Platform, `ant apply` syncs Claude API resources with files, and it has three CLI version thresholds:

| What you use | Minimum CLI version |
|---|---|
| The `ant apply` command | 1.30.0 |
| Vault files in `vaults/` | 1.34.0 |
| A file path under `multiagent.subagents.predefined_agents` or `multiagent.workflows.predefined_agents` | 1.40.0 |

Hana's vault file alone would need 1.34.0. Her lead agent lists `./reviewer.md` under `multiagent.subagents.predefined_agents`, which raises the requirement, so the build image needs CLI version 1.40.0 or later.